**I teach fourth grade, and everyone keeps telling me to "learn AI." I don't want to give up what I care about as a teacher, though. Is there a course that respects that?**

Look at "AI Fluency for pK–12 educators," a course in Claude Academy's Claude for K-12 collection. It is built to help pK-12 educators develop practical AI fluency, and it does so through a model called the 4D Framework. The course frames that fluency around supporting student learning while educators stay true to their own mission and values, which is the concern you raised. A fourth-grade teacher falls within its pK-12 audience.